An operations lead at a bike retailer has been asked what exactly the marketing team would be adding to Claude for its ad work. She wants a parts list by name so she can match each piece to a teammate's task.

The marketplace listing for Google Ads and Meta Ads Skills by PaidSync.ai shows one connector, Paidsync, which connects to `mcp.paidsync.ai`, and these skills:

- `ad-budget-pacing` projects month-end spend against an agreed budget.
- `ad-copy-writer` reviews and writes ad copy within each platform's limits.
- `ad-waste-finder` finds wasted ad money and ranks it in dollars.
- `ads-drop-diagnosis` explains why results dropped or cost per result rose.
- `ads-results-recap` writes weekly, monthly or any-period recaps.
- `agency-weekly-check` triages every client account in one pass.

According to the listing, the skills run on exports or live through the connector.